**Ask for something only the server's tool can answer**

To learn whether an agent can reach a ticketing MCP server as itself, give a Claude Managed Agents session a message that requires one of that server's tools, such as a request to read a ticket. Approve the tool call if approval is required. Then search the session's events for the tool's output, which arrives in `agent.mcp_tool_result`. This run is necessary because storing a `wag` credential, the basis of workload authorization grants (beta), sends nothing to the server.